**Q: How does the Impact Assessment Document wrap up? Any next steps?**

The Impact Assessment Document, which the Optimization Function Selection skill in Anthropic's bio-research plugin tells Claude to produce, ends with a comparison and a to-do list. A comparative table places your project beside two benchmarks and one alternative, recording each one's type, X-score and Y-score, with scores given as Low, Medium or High on the two evaluation axes. Notes cover your key strengths, what you can learn from each benchmark, and why you are not pursuing the alternative. Three action items follow: a specific step to strengthen the X-axis score or argument, a specific step to strengthen the Y-axis score or argument, and communication alignment with key stakeholders.